**What are the Claude API's rate limit headers called?**

*I went looking for something like `X-RateLimit-Remaining` on Claude API responses, since that's what I'm used to elsewhere. Which names should my C# code check?*

Look for the prefix `anthropic-ratelimit-`. The Claude API's rate limit response headers are named `anthropic-ratelimit-*`, and one example is `anthropic-ratelimit-requests-remaining`.

To see them from the Claude C# SDK, make the call through `client.WithRawResponse`, which returns the HTTP response in place of the parsed object. With the result of `client.WithRawResponse.Messages.Create(...)` stored in `response`, look the header up by name:

```csharp
if (response.TryGetHeaderValues("anthropic-ratelimit-requests-remaining", out var values))
{
    Console.WriteLine(string.Join(", ", values));
}
```

Afterwards, `await response.Deserialize()` provides the `Message`.